An operations analyst charting her company's Claude artifact creation is comparing days in early August 2026 with days later that month. She asks whether the two stretches measure the same thing, and where artifacts made in Claude Code or Cowork show up.

The stretches differ. In the `AnalyticsArtifactActivity` data of the Claude platform's organization Analytics API, Claude Code and Cowork artifacts are counted from 2026-08-17 onward. Days before that date contain claude.ai chat artifacts only. Where Claude Code and Cowork artifacts are counted, they report under the MIME type `text/html`. The analyst should mark 2026-08-17 on her chart, since the `text/html` bucket includes those two products' artifacts from that day, while any earlier day reflects claude.ai chat alone and says nothing about artifacts from Claude Code or Cowork.